**Rebuilding a message thread in Python after a 404**

*My continue call came back `thread_not_found`. Can someone show the rebuild request? Python SDK, beta message threads on the Claude API.*

Work from your own saved copy of the conversation. First remove `cache_control` breakpoints from its earlier messages and drop any response that stopped with `schema_enforcement_failed`. Then send everything, new messages included, as a create request that carries `system` and `tools` again:

```python
rebuilt = client.beta.messages.create(
    model="claude-opus-5-6",
    max_tokens=1024,
    system=system_prompt,
    tools=tools,
    messages=cleaned_history,
    thread={"type": "create"},
    betas=["message-threads-2026-08-12"],
)
```

The next turn continues from the fresh response, using `thread={"type": "continue", "previous_message_id": rebuilt.id}`, with only the new messages and without `system` or `tools`.